**Three checks on a transformed module, compared**

After Claude rewrites a legacy module with the code-modernization plugin's `modernize-transform` command in Claude Code, three mechanisms examine the result from different angles. Claude also writes transformation notes, but the plugin treats those as Claude's own evidence, not as independent confirmation.

| Check | When it runs | What it examines | What follows |
|---|---|---|---|
| `compare.py` script | Step 3, when the legacy code can run locally | Pairs of legacy and new outputs | A same-or-different decision made by the script, not by Claude's judgment |
| architecture-critic subagent | Step 5 | The new code against the target stack's best practice | Claude applies HIGH-severity feedback and lists the rest in the notes |
| `modernize-verify` command | As a separate command | The tests, the comparison and new inputs | One verdict |

The comparison script reads the list of output pairs for the system named by `$system` and writes its result to `EQUIVALENCE.json`:

```
python3 "${CLAUDE_PLUGIN_ROOT}/scripts/compare.py" analysis/$system/equivalence/cases.json --out analysis/$system/EQUIVALENCE.json
```

The independent re-check is invoked with the system and module:

```
/code-modernization:modernize-verify $system $module
```

It runs the tests again, repeats the comparison, tries inputs that are new, and delivers a single verdict. The script and `modernize-verify` are concerned with whether behavior matches, whereas the architecture-critic subagent measures the code against best practice for the target stack.